For a website-builder chatbot, Andre planned to show rendered mockups when Claude asks about page layout and plain character sketches when it asks about code structure. He went looking for a way to pick the style separately for every question.

His app uses the TypeScript Claude Agent SDK, where Claude asks clarifying questions with the `AskUserQuestion` tool and `toolConfig.askUserQuestion.previewFormat` decides what goes into each option's `preview` field. That format applies to all questions in the session. With `"html"`, every preview in the session is a styled `<div>` fragment. With `"markdown"`, every preview is made of ASCII art and fenced code blocks.

Andre therefore chooses one value in the query options and writes one renderer for it:

```typescript
toolConfig: {
  askUserQuestion: { previewFormat: "html" }
}
```

A session-wide format does not mean every option gets a mockup. Claude omits `preview` where a visual comparison wouldn't help, such as yes/no confirmations.